Smaller pages and fewer simultaneous requests are the two ways a client can lighten the load on a self-hosted Claude Managed Agents server whose list requests are timing out. The timeout shows up as a request held for as long as 60 seconds, followed by a `529` error. For the failed request itself, wait before trying again, and take the length of the wait from the `retry-after-ms` header.